A derived field, in the Claude Cookbook guide "Content policy enforcement with Claude", is a value that the model judges during extraction. The compiler can create a new one for an added rule, as it did with `signup_bonus_over_1000`. Its definition has a `type` of `["boolean", "null"]`, a `judge` instruction written in prose, and a `source_policy`. Rules that depend on it carry `"uses_llm_fields": true`. The `judge` text below is shortened.

```json
"derived_fields": {
  "signup_bonus_over_1000": {
    "type": ["boolean", "null"],
    "judge": "Look at the headline, body copy, and all text in the creative image. ...",
    "source_policy": "custom"
  }
}
```